Computer use, the Claude tool for screenshot, mouse, and keyboard control of a desktop, has latency as a known limitation. For human-AI interactions it might be too slow compared with a person directing the computer in the ordinary way. The tool therefore best fits work where speed isn't critical, with background information gathering and automated software testing as examples, and it should be run in trusted environments.